Every time a researcher at Ana's agricultural lab submits a spreadsheet of soil readings, Ana's script tries to hand back the results and finds the researcher's own spreadsheet in the pile. She has been skipping it by matching file names.

Claude Managed Agents offers a cleaner test. In the Anthropic Python SDK, `client.beta.files.list` with `scope_id` set to the session ID returns every file in that session: the inputs that were uploaded and the files that the agent wrote. The call passes the beta flag `managed-agents-2026-04-01`. Keeping only files whose `downloadable` value is true leaves the agent-generated outputs, such as reports and charts, and drops the user's input.

```python
outputs = client.beta.files.list(scope_id=session_id, betas=["managed-agents-2026-04-01"])
for f in outputs.data:
    if not f.downloadable:
        continue
    print(f.filename)
```

The Claude Cookbook's Slack data analyst bot applies this filter before it posts files back to a Slack thread.